**How to deploy a Zoom RTMS app behind nginx with a path prefix**

The Zoom plugin in Anthropic's knowledge-work-plugins repository is a partner-built Claude plugin for planning, building and debugging Zoom integrations. Its quickstart for RTMS (Zoom Realtime Media Streams) gives three rules for the case where the app sits behind nginx at a path prefix such as `/my-app/`. In the steps below, `/my-app` is an example prefix and `YOUR_RTMS_BACKEND_HOST` is a placeholder; substitute your own values.

**Step 1. Match the Socket.IO path to the nginx config.** The client reads the page URL, chooses the prefixed path when the URL contains `/my-app`, and otherwise falls back to `/rtms-socket`:

```javascript
const socketPath = window.location.pathname.includes('/my-app') 
    ? '/my-app/rtms-socket' 
    : '/rtms-socket';
const socket = io({ path: socketPath });
```

**Step 2. Make API calls with relative paths.** Build a base path from the current pathname, with any trailing slash removed, and put it in front of each endpoint:

```javascript
const basePath = window.location.pathname.replace(/\/$/, '');
fetch(`${basePath}/api/sessions`);  // NOT fetch('/api/sessions')
```

**Step 3. Proxy the WebSocket location in nginx.** This block sends requests for the prefixed path on to `/rtms-socket` on port 3000 of the backend:

```nginx
location /my-app/rtms-socket {
    proxy_pass http://YOUR_RTMS_BACKEND_HOST:3000/rtms-socket;
    proxy_http_version 1.1;
    proxy_set_header Upgrade $http_upgrade;
    proxy_set_header Connection "upgrade";
}
```

Steps 1 and 3 share one string. The `location` in nginx and the prefixed value of `socketPath` are both `/my-app/rtms-socket`, so a change of prefix has to be made in both places, along with the `includes('/my-app')` check.